The memory tool entry (`memory_20250818`) in the `tools` array of the Claude Messages API takes five optional fields beyond `type` and `name`: `allowed_callers`, `cache_control`, `defer_loading` (boolean), `input_examples` (array) and `strict` (boolean). `allowed_callers` is an array whose items are drawn from four values: `"direct"`, `"code_execution_20250825"`, `"code_execution_20260120"` and `"code_execution_20260521"`.

```json
{"type": "memory_20250818", "name": "memory", "allowed_callers": ["direct"]}
```